# Claude Cowork With and Without a Plugin

A plugin is an installable Claude Cowork package built around a specific job. The comparison below sets working without one beside working with one.

| | Without a plugin | With a plugin |
|---|---|---|
| Suited to | One-off questions and general knowledge | Requests that depend on the organization's pipeline, playbooks, templates, or customers |
| Example request | "what's MEDDIC?" or "draft a cold email" | `/prep-renewal Acme Corp` |
| A recurring workflow | Explained to Claude every time | Run as a chain with the format already defined |

**Without a plugin.** Out of the box, Claude Cowork reads the user's files, runs code in a sandbox, browses the web, and connects to a growing list of apps through MCP connectors. For general or one-off requests, Anthropic's Claude Cowork product guide recommends skipping the plugin and simply asking.

**With a plugin.** The guide says plugins earn their keep when a request rests on organization-specific context. Its hypothetical "Renewal prep" plugin serves a customer success lead. Typing `/prep-renewal` and an account name has Claude pull the account from Salesforce, check recent Zendesk tickets, skim the last three Gong calls, and place a briefing in a Google Doc.

**Moving between the two.** Installation is a single click. After the user approves the plugin, its skills, which are step-by-step playbooks, can be used individually or chained in a workflow. The change is reversible, because a plugin can be disabled or removed at any time from settings.